Marcus builds attendance dashboards for a community college. One morning a class of twenty shows twenty-three people present, and his logs reveal that a few join notifications from Zoom were handled twice. His handler follows this pattern, which adds one each time it runs:

```js
if (evt === 'meeting.participant_joined') state.participants += 1;
```

What he needs is idempotency, so that processing the same event again changes nothing. The Zoom plugin's guide "Automatic Skill Chaining: REST API + Webhooks", in anthropics/knowledge-work-plugins, lists this among its failure-handling minimums. It says to deduplicate webhook events in one of two ways: by `event_id`, or by a composite key made of `event`, `event_ts` and `meeting_uuid`.

Marcus records the key of each event he processes and skips any event whose key is already recorded. The guide's reference architecture also lists idempotency keys in its persistence layer, alongside meeting state.